Rendering a git diff in an HTML playground starts with structuring it: files, each with a `file` path and `hunks`; hunks, each with an `@@` `header` and `lines`; and lines, each typed `context`, `deletion` or `addition` and carrying `oldNum`, `newNum` and `content`. Sample lines show a removed line with a null new number and an added line with a null old number:

```javascript
{ type: "deletion", oldNum: 42, newNum: null, content: "removed line" },
{ type: "addition", oldNum: null, newNum: 42, content: "added line" },
```

The array holding all of this is named `diffData` in the diff review template of the playground skill, from anthropics/claude-plugins-official.